**Q: Since Claude API tiers get assigned automatically, I assume there's no way to ask for more. True?**

False. Placement on a usage tier is automatic, but your organization can also request higher limits.

A usage tier is the set of limits that applies to your organization: spend limits, which cap monthly cost, and rate limits, which cap requests per minute (RPM) and tokens per minute (TPM). Before asking, check your current values in the Claude Console at https://platform.claude.com/spending/rate-limits and https://platform.claude.com/spending/spend-limits, so you know which one is holding you back. The Rate limits page at https://platform.claude.com/docs/en/api/rate-limits covers usage tiers and requesting higher limits.